A bakery wholesaler's ordering assistant reaches the company calendar through an MCP server, a separate service that supplies tools to the agent. In its TypeScript code for the Claude Agent SDK, `mcpServers` (`mcp_servers` in Python) is the one place where the server is both configured and authenticated. The developer's instinct is to copy that whole block, login included, into the new agent definition.

Claude Managed Agents (beta) divides the block between two resources. The MCP servers are declared on the agent, the definition created once with `POST /v1/agents`. Their credentials are provided through a vault on the session, the resource created with `POST /v1/sessions`.

The port therefore has two parts: list the calendar server on the agent, then supply its credentials to the session through a vault.